**Q: Claude refused to open a labeled meeting invite in my inbox, then summarized the same meeting from my calendar. How come?**

Calendar events fall outside sensitivity label blocking, the Enterprise plan beta in which Claude doesn't work with content that has Microsoft Purview labels your organization has blocked. A blocked meeting invitation can therefore still be read as a calendar event, even though the Microsoft 365 connector gives Claude a notice instead of the content when it tries to open the blocked email.

Other Microsoft 365 content goes unchecked too: Teams messages, meeting transcripts, and SharePoint pages and lists aren't compared with your blocked labels.